A support team manager wants his Zoom bot to relay customer notes into a chat. Some notes are very long, and others contain stray invisible characters from pasting.

The chatbot example in the Zoom plugin, a partner-built Claude plugin in the anthropics/knowledge-work-plugins repository, cleans outgoing text with the `sanitizeMessage` helper in `utils/validation.js`, which enforces a 4096-character message limit:

```javascript
function sanitizeMessage(message) {
  if (typeof message !== 'string') return '';
  return message
    .trim()
    .replace(/[\x00-\x1F\x7F]/g, '')
    .substring(0, 4096);
}
```

Anything that is not a string becomes an empty string. For a string, the helper trims surrounding whitespace, strips control characters with the regular expression, and then keeps the first 4096 characters. A longer note is cut at that point, and the remainder is dropped. Both `sendTextMessage` and `sendMessageWithButtons` run their message text through this helper.